Retention of earlier thinking blocks on the Claude API has one benefit, one cost and one thing it leaves alone. The benefit is that prompt cache hits become possible across a conversation. The cost is that more of the context window gets used. Model performance is not negatively affected. Claude Fable 5.2 and Claude Haiku 5.5 are among the models that keep blocks from all earlier turns by default.